A tenant arrives at a law school housing clinic with a notice from his landlord. Ten minutes into his first interview he asks the student across the table whether he should keep paying rent. The student has Claude open, running the client-intake skill from the legal-clinic plugin in Anthropic's claude-for-legal repository, and is tempted to ask it for an answer to pass along.

The skill tells Claude not to give advice during intake. Its reason is one of sequence: "Intake is gathering; advice comes after analysis and professor review." At this stage nobody has analyzed the tenant's situation and the supervising professor has reviewed nothing.

So `/legal-clinic:client-intake` is used to collect his account in his own words, record key facts and their documentation, identify legal issues, and surface deadlines. Advice on the rent question waits until the analysis is done and the professor has reviewed it.